**Which names in a condition are quoted and which are bare**

A team such as `acme/payments`, a bot such as `bot:dependabot`, and a fact such as `pr/files_changed` are written bare in a Claude Approvals condition, provided no `!` precedes them. A person's login needs single quotes, as `'ana-acme'` shows, and so does a branch pattern like `'release/**'`. Once an item in a list of people starts with `!`, the entire item is wrapped in single quotes, even a team: `'!acme/interns'`. The condition as a whole stays in double quotes in the policy file.

```yaml
"ALL pr/authors = bot:dependabot"
"pr/base = 'release/**'"
```